**Booking payroll that spans two months**

Understated monthly labor cost and cash recorded in the wrong period are the two results of guessing how to book a payroll whose period closes on the 31st and pays on the 4th. Dating everything to the period end because the work happened then is the mistake to avoid. Cash belongs on the pay date, and one question to the owner settles the rest: a business that accrues gets its wages split, and one that never has gets no made-up accrual entries. Claude takes this guidance from the payroll-prep skill in Anthropic's Small Business plugin.